An object whose `type` is `"external_key_validation"` holds the outcome of testing an external key config against a customer's KMS. That `type` value never varies and is the field's default. Alongside it sit just two other fields, `status` and `error`, for a total of three. The Claude API returns this object from the Validate External Key endpoint, which belongs to the beta organization API.